**Q: I tried `"decision": "block"` in a Claude Code `ElicitationResult` hook a while ago and it did nothing. So is `"action": "decline"` the only way to block a user's answer to an MCP server?**

No, there are two other ways: exit with code 2, or print a top-level `"decision": "block"`. The MCP server receives the same `decline`.

Your test may have hit a bug. Claude Code ignored a top-level `decision` from `Elicitation` and `ElicitationResult` hooks from v2.1.105 until the fix in v2.1.284.

If a hook combines methods, exit code 2 makes Claude Code ignore a `hookSpecificOutput` printed by that hook, and `"decision": "block"` overrides an `action` in the same output. Neither the user nor the server sees why the hook declined.